Up to 100 workspace IDs (`wrkspc_...`), sent as `workspace_ids[]`, can be used to find the Anthropic telemetry destinations that cover particular workspaces. Covering just one of the given workspaces is enough for a destination to be returned, whether it is enabled or disabled. Passing an empty list yields no matches at all. In the Anthropic Terraform provider, this filter is the `workspace_ids` argument of the `anthropic_beta_telemetry_destinations` data source.